**What happens when my MCP server uses an extension and the client has never heard of it?**

The responsibility lies with the side that supports the extension, which here is your server. Model Context Protocol (MCP) revision `2026-07-28` says that when only one party supports an extension, that party MUST do one of two things: revert to core protocol behavior, or reject the request with an appropriate error. The rule is symmetric, so a client that supports an extension the server lacks has the same obligation. To decide between the two options, check the extension's own documentation, since extensions SHOULD document the fallback behavior they expect. Support is visible in the `extensions` field of each party's capabilities.